**I've been automating our admin work against the Claude API for a while. My understanding is that one call handles both creating a Plugin's installation setting and changing it later. Is that correct?**

That's correct. The beta Set Plugin Installation Setting endpoint covers both cases: it sets an installation setting or changes one. An installation setting says which members a Plugin is for.

```
POST /v1/organizations/plugins/{plugin_id}/installation_settings/{target}
```

The endpoint applies to an organization-owned Plugin, named by `{plugin_id}`. The setting it writes can have either of two scopes: the whole organization, or one RBAC Group. Unlike the endpoint that lists a Plugin's settings, this path ends in a `{target}` segment.